MCP roots, the files and folders granted to a Model Context Protocol server, address the problem of locating files on a local machine. Consider a server with a `convert_video` tool that converts an .mp4 file to .mov and requires a file path. If roots did not exist and a user said "convert biking.mp4 to mov format", Claude would call the tool with only the filename. Claude has no way to search the entire file system to discover where the file actually lives.